**LG CNS on the model and the harness as compounding layers**

The LG CNS team regards the Claude model and the harness around it as two layers that compound. Its harness is an engineering orchestration layer built around Claude Code for modernizing legacy enterprise systems. Hyosup Bae, Director and Head of Build Center at LG CNS, gave this forecast in Anthropic's case study: "The model gets more capable, the harness becomes more sophisticated, and as the two evolve together, the quality and scale of modernization outcomes we can deliver to customers will continue to improve."